*Odd one: our alerts watch `/v1/messages` failures, yet some Claude Mythos 5.2 conversations die without ever showing up there. We count tokens before each send. Where should I look?*

Check the counting call. Claude Mythos 5.2 has preserved thinking, meaning a replayed `thinking` block must match the conversation that produced it, and `/v1/messages/count_tokens` runs that check too. With `thinking.block_binding.prefix_mismatch_behavior` set to `"error"`, a block that fails gets the same 400 from the counting endpoint that `/v1/messages` would return. The `anthropic-thinking-prefix-mismatch` diagnosis header comes along when present, though it is unpublished and shouldn't be relied on.

An app that counts first therefore hits the rejection one step early. Extend your alerts to that call, and don't retry the identical body, because it fails the same way.